**Onboarding letter: your first MCP connector request in our Go codebase**

Welcome aboard. Your first task touches the code that lets Claude use tools hosted on an MCP (Model Context Protocol) server, so here is what to know before opening it. We use the Claude API's MCP connector, a beta feature, through the Anthropic Go SDK.

Read this request once from top to bottom:

```go
response, err := client.Beta.Messages.New(ctx, anthropic.BetaMessageNewParams{
    Model:     "claude-opus-5-6",
    MaxTokens: 16000,
    Betas:     []anthropic.AnthropicBeta{anthropic.AnthropicBetaMCPClient2025_11_20},
    MCPServers: []anthropic.BetaRequestMCPServerURLDefinitionParam{
        {URL: "https://mcp.example.com/mcp", Name: "my-server"},
    },
    Tools: []anthropic.BetaToolUnionParam{
        {OfMCPToolset: &anthropic.BetaMCPToolsetParam{
            MCPServerName: "my-server",
            DefaultConfig: anthropic.BetaMCPToolDefaultConfigParam{Enabled: anthropic.Bool(false)},
            Configs:       map[string]anthropic.BetaMCPToolConfigParam{"search_tickets": {Enabled: anthropic.Bool(true)}},
        }},
    },
    Messages: []anthropic.BetaMessageParam{
        anthropic.NewBetaUserMessage(anthropic.NewBetaTextBlock("List my open tickets")),
    },
})
```

Three things in it are easy to break during an edit.

First, the connector comes in two halves, and a request needs both. `MCPServers` defines the server, and the `BetaMCPToolsetParam` in `Tools` points back at it. If you delete or move one half, handle the other in the same change.

Second, the string `"my-server"` appears twice on purpose. A `BetaRequestMCPServerURLDefinitionParam` carries a `URL`, which says where the server is, and a `Name`. The toolset's `MCPServerName` has to repeat that `Name`, so a rename always touches two lines.

Third, the beta status shows in two places. The call goes to `client.Beta.Messages.New` with `anthropic.BetaMessageNewParams`, and the `Betas` slice holds `anthropic.AnthropicBetaMCPClient2025_11_20`, the constant that turns the connector on. The message helpers are the beta ones too: `NewBetaUserMessage` and `NewBetaTextBlock`.

Check `err` right after the call, before reading `response.Content`.